After a laptop crash, a freelance developer has lost the console output from the Java tool that submits bulk subtitle clean-up jobs for a film festival. The job identifiers were printed there and saved nowhere else, and she needs them to check progress and collect the output.

Those jobs are Claude Message Batches, groups of Messages API requests processed asynchronously, and the Claude Java SDK can list them. Chaining `list()`, `autoPager()` and `forEach` prints each batch's ID in one statement:

```java
client.messages().batches().list().autoPager().forEach(b -> System.out.println(b.id()));
```

With an ID recovered, she can pass it to `client.messages().batches().retrieve(...)` to read `processingStatus()`, and to `resultsStreaming(...)` once the status equals `MessageBatch.ProcessingStatus.ENDED`. Results remain available for 29 days after a batch's creation, which sets her deadline for fetching them.